**`browser_state`: sole content or addition**

`browser_state` plays two roles in results for Claude's browser use tool (`browser_toolset_20260801`). For `new_tab`, `switch_tab`, `close_tab` and `list_tabs`, the tab-management members, a successful result consists of exactly one such block and contains neither text nor an image. For every other member, the block may accompany the text or image in the result. A typical use is the `key` result after Enter loads a results page, where it reports the tab's updated URL.